The `/alts-brief` skill in Anthropic's Claude for Financial Advisors plugin treats returns on alternative investments as inception-to-date, so Claude is told not to compute a per-quarter IRR (internal rate of return) from period figures. Before display, Claude must check whether IRR arrives as a decimal fraction. An implausibly large result is flagged as reflecting an early or unusual cost basis and is not presented as a return the advisor can explain. The brief also says whether figures are net or gross and does not mix the two in one comparison.